**I've built tools for Claude before, so I assume that for web search I have to write the function that calls a search engine and passes results back. Which search provider should I wire up?**

None. The built-in web search tool is an exception to the pattern you know. With other tools, the developer supplies the implementation, but here Claude handles the entire search process automatically. Your only job is to provide a simple schema that enables the tool. The Claude Academy course "Claude with Google Cloud's Vertex AI" shows it in Python:

```python
web_search_schema = {
    "type": "web_search_20250305",
    "name": "web_search",
    "max_uses": 5
}
```

Add that object to your tools list and skip the search function entirely.